A team building a travel-booking assistant on the Claude API has a dozen ideas for making it faster and no agreement on which to try first. Sorting the ideas by what each one puts at risk gives them a plan, because Claude API latency levers come in three kinds. Request and display settings, such as prompt caching and streaming, aim to leave the model's abilities alone. Loop and output changes alter what the model sees or writes. Tradeoffs give up dollars, capability or answers in return for seconds.

If neither the team's requirements nor its latency profile (the record of where the time goes) sets an order, the levers should be tested in that sequence: settings first, loop and output changes second, tradeoffs last. Each candidate still runs through the team's eval, the test set that checks answer quality.